**Q: My Python Agent SDK agent runs in `acceptEdits` mode with several tools in `allowed_tools`. I still want my own code to inspect those pre-approved calls. Where do I put that check?**

Put it in a `PreToolUse` hook. The `can_use_tool` permission callback is the wrong place, because the Python Agent SDK invokes it only when permission evaluation ends in a prompt. Three kinds of approval let a call skip the callback:

- an entry in `allowed_tools`
- an allow rule in settings
- the permission mode, such as a file edit in `acceptEdits` mode

A `PreToolUse` hook runs for those already approved calls too, so it can check what `can_use_tool` never sees. Keep `can_use_tool` for the decisions that would otherwise appear as an interactive permission prompt.